**Q: I've been assuming that sec-default shields every report involving one of our organization's agents from user-installed plugins. Is that right?**

Not entirely. At `agent.report`, Claude Code's sec-default mod skips the user tier (the plugins a person installs) when the event's provider tier is `prepend` or `append`, the organization's tiers. Two cases fall outside that hold. First, a fork of an organization's agent reads as `core`, so its report passes through the chain as usual. Second, `provider` for a forked skill or command is the skill's or command's own. A person's skill or command whose `agent:` names an organization's agent therefore reads as `user` at `agent.report`, and the event does not continue past the user tier for it.